Whenever a call fails, a marine-forecast briefing app for sailors retries with a backup Claude model, switching from `claude-opus-5-6` to `claude-sonnet-5-6` in the middle of a conversation. On those turns the long forecast prompt is not read from the cache, though its text is identical.

Cache diagnostics on the Claude API labels this `model_changed`. With the previous response's `id` passed as `diagnostics.previous_message_id`, that `cache_miss_reason` type means the `model` differs from the one in the previous request, for example because a fallback, a router or an A/B test selected another. The prompt cache is per-model, so matching text does not help across the switch. The fix is to hold the model constant within a cached conversation: the app picks a `model` value when the briefing begins and sends that value on each later turn.